A warehouse stock assistant always makes exactly two calls to Claude per question, a number that the developer hard-coded. The code never checks whether a second call is wanted or whether the reply is final. The Claude Messages API signals this in every response through `stop_reason`, and that field drives the tool loop, the cycle of Claude calling a function and the code returning its output. A value of `tool_use` calls for another request: the code runs the function named in the `tool_use` block and sends the output as a `tool_result` block in a `user` message. A value of `end_turn` ends the loop. The developer replaces the fixed count with a branch on this field after each response. Those two values aren't the full list, as other stop reasons exist, so the branch shouldn't treat everything other than `tool_use` as `end_turn`.